`agent_with_overrides` has a limited reach in a Claude Managed Agents multiagent session (beta). It overrides agent configuration for one session, and the changes apply to the coordinator, the agent that delegates, and to the copies it spawns through a `{type: "self"}` roster entry. The overrides stop there. Roster agents referenced by ID, whether as a bare string or as an agent reference, always run with the configuration they were created with.